Most turns from a pottery studio's kiln-booking agent finish with a request for a picture of the screen. A few end on typing, and the developer wants those covered too.

With the computer use tool (`computer_toolset_20260801`), several actions returned in one response form a batch action. On a supporting model such as `claude-opus-5-6`, Claude typically finishes a batch with `screenshot` so it can observe the outcome before determining what to do next. When a batch ends otherwise, the application can attach a screenshot as an extra `image` block on the last result:

```json
{
  "type": "tool_result",
  "tool_use_id": "toolu_01Ppr3sZ3TnE9m6VUu4RyH2K",
  "toolset_name": "computer",
  "content": [
    { "type": "text", "text": "OK" },
    {
      "type": "image",
      "source": {
        "type": "base64",
        "media_type": "image/png",
        "data": "iVBORw0KGgo..."
      }
    }
  ]
}
```

Claude then always receives the screen's current state, and a round trip is saved compared with waiting for Claude to ask.